**Q: I'd like my agents to have one common store for what they remember and the docs they read. I assume Meko means wiring the parts together myself and writing SQL?**

No, not according to Meko's listing in the Claude marketplace. Meko offers a place to keep shared context, which covers three things: agent memory, conversations and knowledge base documents. That context can be shared across agents and harnesses. Meko says it has already stitched these pieces together behind the scenes, so users don't have to do that assembly themselves. It also claims that everything works out of the box with natural language and that no knowledge of SQL is required.